The Anchor Activity part of the ELA teacher plan in the `k12-lesson-differentiation` skill does not write a new task. It pulls the shared one with

```
from_shared: anchor_activity
```

which is the same student-facing task printed on every student material. The plan then adds one teacher-only line saying when to deploy the activity and why it requires genuine ELA (English language arts) thinking.